The `tres-request-skill-update` skill, which collects feedback about the TRES Finance plugin for Claude Code, lists separate follow-up questions for bug reports and for MCP/data issues. For a bug, Claude is told to ask what exactly happened, what was expected instead, what the user was doing (steps to reproduce), what any error message said, and for a specific example such as a tx hash, wallet address or input used. For a problem with the TRES MCP, Claude asks which MCP tool or query was involved, what data came back and what was wrong with it, what the data should have looked like, and which query or identifiers were used.